An engineer at a conference-organizing firm has prototyped an agent that compares venues. The design has it connecting to the firm's MCP servers and pulling in specific web pages. Deployment is set for Claude Models on Google Cloud (Google managed), so the design needs checking against what that offering lacks.

For agent infrastructure, it doesn't support Agent Skills, the MCP connector, or programmatic tool calling. Claude Managed Agents is unavailable as well. Among server-side tools, code execution, web fetch, and advisor are unsupported. The prototype's MCP connector and web fetch steps therefore can't ship there.

Tool use itself is supported. The venue agent can be built on the Messages API with the web search tool, browser use tool, bash tool, computer use tool, memory tool, and text editor tool, all of which work on Claude Models on Google Cloud (Google managed).